Step 1 of the bid/no-bid process in the `customer-inquiry-intake` skill, from Anthropic's Claude for Manufacturing plugin, checks a customer's request against what the plant can actually build. The yardstick is the plant's capability profile, which is captured when the plugin's `onboarding` skill runs. That profile covers five things: materials, processes, size envelope, demonstrated tolerance capability and certifications held.